Before approving a third-party MCP server, an IT administrator wants to look at its tools but is wary: a hostile description could hide escape sequences that tamper with her terminal. The MCP Inspector CLI guards against that in everything it prints from a server, including tool and server names, descriptions, results, resources and error messages. In human-readable text, control characters are swapped for visible stand-ins, so ESC appears as `␛`. In JSON output they are escaped as `\uXXXX`, and the JSON is unchanged once parsed.

```bash
mcp-inspector --cli https://api.example.com/mcp --transport http --method tools/list
```

As a result, what the server sends back can't rewrite her terminal, set her clipboard or spoof the window title.